`ANTHROPIC_AWS_BASE_URL` replaces the AWS gateway URL that the Anthropic CLI (`ant`) calls on Claude Platform on AWS, a platform supported from `ant` 1.42.0 (later for `ant apply`). Its command-line counterpart is `--aws-base-url`.

```sh
export ANTHROPIC_AWS_BASE_URL="<gateway URL>"
```

The general host overrides, `--base-url` and `ANTHROPIC_BASE_URL`, are not used on this platform.